**Follow-ups, interruptions and alternative approaches in the Claude Agent SDK**

Three common needs share one solution in the Claude Agent SDK: asking the agent a follow-up question, recovering after a run was interrupted, and branching off to test another approach. Each depends on the agent keeping its earlier context, meaning the files it read, the analysis it did, and the decisions it reached. That context comes back when you return to the session, which is the conversation history the SDK accumulated and stored during the prior run.